# Checklist: Resuming a Stopped Turn by Hand on a Ruby Message Thread

Message threads are a beta feature of the Anthropic Ruby SDK that hold a conversation on the server. When `resumption` is enabled and the `resumption-2026-10-08` beta is in use, a reply may stop before it is finished. Work through this list when your code continues such a reply.

**Before the first request**

- Set credentials and MCP servers when you create the thread or the tool runner. Avoid setting them per call if you use a runner or might resume by hand.

**Making the resuming call**

- After a plain call, use `thread.send_message` with no messages.
- After a runner from `thread.tool_runner`, call `thread.tool_runner` once more and reapply any `add_tools` and `remove_tools`.
- Expect the new runner to run the turn's earlier tool calls too, even those where a previous runner left with `break`. They are not in the message it yields. To control which calls run, finish with `send_message` and answer the calls in `thread.messages` yourself.

**What carries over**

- The stopped call's params and `extra_headers`, credentials included, are reused for the resuming request only.
- `fallback_credit_token` and other `request_options` are not reused.
- Pass per-call values again after a failed call or a broken stream, when you pass a token, or when you disable resumption.

**Changing values**

- Replace params one at a time, and replace `extra_headers` as a whole.
- Pass the value to the resuming call or set it with `thread.update`. If a runner resumes, update before calling `thread.tool_runner`.
- Giving `runner.params` the value it already has does not count as a replacement.
- The API can reject a resume whose request fields changed, including the user profile, the workspace and the MCP servers.